**Q: I assumed a Claude Enterprise MCP tunnel could front any internal service, so I was about to add our wiki and a no-auth MCP server to the Docker Compose install. Is that fine? And does our login server need anything?**

Leave both out. A route, which maps a name to an internal server URL, should point only to an MCP server that requires OAuth. The one other permitted target is that server's authorization server, if sign-in needs it.

The authorization server needs its own route for OAuth sign-in through the tunnel in two cases: it sits inside your network, or its source-IP allowlist blocks Anthropic. Check your login server against both conditions, and add a route if either applies.